Block's stated goal for its AI knowledge, according to Head of AI Capabilities Bradley Axen, is to document everything it is learning from the people doing the work and put it into a system where everyone benefits. He described this aim in an interview with Anthropic published October 8, 2026. The intended result is that every time someone runs an agent, they know it has the best context available to contribute to their work.